**Our service account already belongs to the default workspace without us ever adding it. I figured I could just call the update endpoint to give it a role there. Is that how it works?**

That call is the wrong tool for this membership. The Claude API's Update Service Account Workspace Member endpoint, `POST /v1/organizations/workspaces/{workspace_id}/service_accounts/{service_account_id}`, can change only explicit memberships. What your service account has in the default workspace is an implicit membership, so the update endpoint cannot set a role on it.

To give it a role there, add the service account to the workspace explicitly with `POST /workspaces/{workspace_id}/service_accounts`, using the default workspace's ID as `workspace_id`.